The `budget` echo in a Claude Managed Agents `session.usage` event repeats the spending cap that was set on the session. It is included when the session has a budget. Because the event also reports `list_cost`, the tracked cost so far, a single event shows both the consumption and the cap it is measured against. A budget's amount is expressed in cents, so an amount of "500" stands for $5.